**Why would a subagent in Claude Managed Agents reply that it doesn't know which file to check, when the lead spent three turns working with that exact file?**

The subagent never saw those three turns. In a multiagent session of Claude Managed Agents (beta), every agent runs in its own thread, a context-isolated event stream with a separate conversation history. The threads do share one container filesystem, so the file is reachable, but nothing tells the subagent where to look unless the task says so.

Fix this in the lead's `system` prompt. Instruct it to write the input paths and the output paths into every task it delegates. A brief for a verifier, for example, should name the JSON file to check, the document to compare it with, and the path for its results.